# Check your understanding: Anthropic Terraform provider authentication

Each statement concerns the Anthropic Terraform provider on the Claude API. Decide whether it is true before reading the answer.

**1. "After `ant auth login`, I must set a variable so that Terraform finds my profile."**

False. The login activates its profile, and the provider finds the active profile unaided. The thing to watch is the reverse case: a variable earlier in the credential lookup order, `ANTHROPIC_API_KEY` for one, beats the login until you unset it.

**2. "On GitHub Actions, the federation environment variables work as well as a federation profile."**

False. `terraform apply` fails with the variables. It connects once for the plan and again for the apply, while the API by default honors a GitHub Actions identity token one time only. A profile saves the access token that the second connection depends on.

**3. "An `anthropic_federation_rule` for GitHub Actions is better keyed on claims than on the subject."**

True. GitHub Actions writes the subject in more than one format. A rule for pushes to main puts `repository_id`, `repository_owner_id`, `ref = "refs/heads/main"`, and `event_name = "push"` under `match.claims`. Alongside them go `name`, `issuer_id`, `oauth_scope = "workspace:developer"`, `workspace_id`, and a `target` holding `service_account = { service_account_id = ... }`. Matching runs trade their OIDC token for a short-lived access token.

**4. "Renaming an `anthropic_service_account` updates it in place."**

False. The rename replaces the account, and the API won't archive the outgoing one while a federation rule targets it. Add `lifecycle { create_before_destroy = true }` to the resource.